An agent whose tools all come from plugins that haven't connected yet may be tempted to mark the whole list as deferred. The Claude API can answer such a request with a 400. Adding a regular tool afterward is no remedy on models with preserved thinking, Opus 5.5 among them, since regular tools must not be appended mid-conversation. If tool use is at all possible, the first request should already declare at least one tool that does not carry `defer_loading: true`.